`/ip-legal:takedown --respond` is the triage mode of the takedown skill in the ip-legal plugin of Anthropic's claude-for-legal repository. It reads a DMCA takedown notice the user received and assesses five things: license, fair use, defects, the host's §512(g) compliance, and the sender's credibility. It then lays out four options, which are comply, counter, engage and ignore. The mode finishes by recommending a course and writing a triage memo.